A procurement specialist at a public university is assembling a vendor file on Anthropic. A colleague in security would like to read the independent audit reports and certificates, and a colleague in disability services would like documentation on how accessible the Claude apps are. She needs to know where each comes from.

The two sets come through different routes. Anthropic's security documentation, including SOC 2 Type II reports and ISO 27001 and ISO 42001 certificates, is available on Anthropic's Trust Portal, so she can send the security colleague there. Accessibility Conformance Reports, also called VPATs, are available on request, and they cover the Claude web and mobile apps. For those she has to ask Anthropic directly. Her file should note that scope, since the VPATs Anthropic mentions are for the web and mobile apps.